Reserve the self-hosted sandbox in Claude Managed Agents (beta) for one situation: the agent's tools must run on infrastructure you control. Every other case belongs to the cloud environment, which is the default. There, Anthropic runs an isolated container for each session and you host nothing. The cloud environment is also the place to begin when you are new to Managed Agents or have not yet worked out which option fits.